# Design Note: Keeping MCP SDK Tier Percentages Meaningful

**Context.** The Model Context Protocol (MCP) ranks SDKs through SEP-1730, the SDK Tiering proposal. Its tiers rest on conformance tests, which are executable checks of the specification's normative requirements. An SDK needs to pass 80% for Tier 2 and 100% for Tier 1.

**Problem.** A percentage says only as much as the suite that produces it. Before SEP-2484 (created 2026-03-27), no mechanism kept the suite synchronized with the specification. If the suite fell behind, an SDK could report "100% compliant" while major features were missing from it. Maintainers meanwhile built from English prose, and tests that arrived late sometimes revealed that two "compliant" SDKs behaved differently.

**Decision.** SEP-2484 attaches tests to the lifecycle of SEPs, the numbered MCP proposals. Because a covered proposal needs a merged conformance scenario to reach `Final`, the suite expands exactly as fast as the spec, and the tier percentages become a meaningful measure of spec coverage.

**Boundary.** The rule covers only Standards Track SEPs that introduce or modify observable protocol behavior, which is behavior that a conformant peer is able to detect. Proposals outside that boundary need no scenario.

**Versioning.** A scenario is merged before the spec version that contains its feature has been released, so no dated version is available as a target yet. The scenario instead targets the conformance repository's draft spec-version tag for the upcoming release. Once that version is released, the normal release process changes the scenario's tag from the draft tag to the dated version.